**Q: Of the Purview label and connector features Anthropic announced for Claude Enterprise in December 2026, which were generally available and which were still beta?**

As of the December 9, 2026 announcement, label blocking was generally available for Claude Enterprise. It stops Claude from acting on files and email with chosen Microsoft Purview sensitivity labels in the Microsoft 365 connector and the Office add-ins, though not across all files or surfaces. Three features were in beta, with availability varying by organization: inference hook file checks on chat and project attachments, label IDs on upload events in the Compliance API, and connector visibility through the Admin API and Compliance API. The connector beta excluded HIPAA-ready organizations.